In the event parser for a trivia-night question generator, a developer assumes that every record about Anthropic's handling of Claude content means a person looked at it. Then a record named `cmek_preserve` arrives, and the parser announces a human view.

Access Transparency, available to eligible customers, keeps two things apart. An `anthropic_access` event represents a human view of covered content. A `cmek_preserve` event is a preservation record (CMEK stands for customer-managed encryption key), and it is the one Access Transparency event that automated processing can initiate.

Routine automation leaves no `anthropic_access` trace: model serving, safety classifiers and abuse-detection pipelines process content during normal operation without generating that event. The parser should count `anthropic_access` as human access and give `cmek_preserve` its own branch for preservation.